**I figured enabling the `aws` feature on the Anthropic Rust crate gets me Amazon Bedrock. Correct?**

No, those are separate features. In the beta Anthropic Rust SDK, `aws` is the Cargo feature for Claude Platform on AWS, and its client lives in the `aws` module. Amazon Bedrock needs the `bedrock` feature:

```bash
cargo add anthropic --features bedrock
```

That one feature covers two Bedrock clients. For `bedrock-mantle`, import the `bedrock_mantle` module. For `bedrock-runtime`, import the `bedrock` module. All three modules sit under `anthropic::platforms`. There is no need to look for a distinct feature for `bedrock-mantle`, because the choice between the two Bedrock clients is made by the module you import.